**Q: Where do I set the schema version on an MCP event type? I need clients to notice when my payload changes.**

No such field exists. SEP-3415, the Model Context Protocol (MCP) Events Extension (created 2026-10-05, status Final), has no `schemaVersion` on event types or occurrences, and no version negotiation at subscribe time. It relies on additive schema evolution, plus server-initiated termination of subscriptions on removal or a breaking change.

For clients that want exact drift detection, the SEP mentions an in-band fingerprint, such as a `payloadSchema` hash carried in `_meta` on the descriptor and echoed on each `EventOccurrence` (one delivered event). That is only a possible additive follow-on, best revisited once the core protocol settles tool naming and versioning, and is not part of this revision.